`TUNNEL_TOKEN` is the environment variable that carries the tunnel token in a Docker Compose deployment of MCP tunnels on Claude Platform, a feature in research preview. The compose file takes the value from the host's environment and defines no default for it. An export therefore has to be repeated whenever you open a fresh shell, and again after the host reboots. On a host installed with programmatic access, the export looks like this:

```bash
export TUNNEL_TOKEN=$(sudo cat data/tunnel-token)
docker compose up -d
```